**Reviewing a teammate's observability PR for our Claude Mythos 5.2 integration. It treats all history changes alike. Should anything be labelled specially?**

Ask for compaction to be named explicitly. Claude Mythos 5.2 has preserved thinking: the Claude API checks each replayed `thinking` block against its prefix, meaning the `system` prompt, `tools` and messages that came before it. Compaction is the one sanctioned boundary where that prefix legitimately changes, and the logs should identify it as such. With that label in place, a reader can separate a deliberate compaction from prefix changes that aren't sanctioned, such as a re-rendered system prompt, a truncated turn or an old tool result trimmed later by the client.